Older tool results and the calls that produced them could be cleared automatically from a Claude API conversation starting September 29, 2025. The clearing took place as token limits drew near. This behavior was what the first release supported of a beta feature meant to provide strategies for automatic context management, and Anthropic named that feature context editing.